**Wording a test request like a real user**

Fatima builds internal tooling and is testing a commit-message skill in her Claude Code plugin. Her draft test begins with "Use the commit skill to...", although her colleagues never type that. They just describe their change and ask for a message.

In an eval case for `claude plugin eval` (Claude Code v2.1.269 or later), the body of `prompt.md` is the message Claude receives in each run. It should be a request that one of the plugin's skills ought to handle, phrased as a user would type it, without naming the skill. Fatima replaces her draft with this:

```markdown
---
max_turns: 10
allowed_tools: [Read, Glob, Grep, Skill]
---

Write me a commit message for this change: I renamed getUser to fetchUser and updated the three call sites.
```

The change is described in the prompt itself because each run begins in an empty working directory.